# How Cowork gets a local file into the cloud

Cowork fetches a copy of a single file when a task needs that file in the cloud. Claude copies just that file, and the folder that holds it stays on your computer. The file has to be in a folder you've connected, and Claude Desktop has to be open, because a session in the cloud reaches local files only through the desktop app. If the app is closed, the task keeps running but can't reach your local files.